While tidying an old script, Ling noticed a beta header on the call that fetches a plugin release for her Claude Enterprise organization. She wondered whether she could delete it, and what else had to be in place if she did.

On the Get Plugin Version endpoint of the Claude API's Plugins API, the header `anthropic-beta: ce-plugins-2026-09-01` is accepted but not required, so she may keep it or remove it. The condition is that a request lacking the beta header must send `anthropic-version`. Her cleaned-up call, with no beta header, looks like this:

```bash
curl https://api.anthropic.com/v1/organizations/plugins/$PLUGIN_ID/versions/$VERSION \
    -H 'anthropic-version: 2026-10-21' \
    -H "Authorization: Bearer $ANTHROPIC_API_KEY"
```

Removing both headers would leave the request without something the endpoint requires.